**Auditing Playwright test code**

Playwright test code can be put through an audit from inside an AI agent session. The request is written in plain language; one example, taken from the README of TestDino Plugins, points the audit at a single Playwright spec:

```text
Run a TestDino audit on this Playwright spec
```

A prompt like this invokes the TestDino audit flow, one of the capabilities offered by the TestDino plugin.